While tidying the database of a grant-writing assistant, an engineer finds a table that pairs each Claude API message identifier with the nonprofit it was sent for. No screen reads from it, so it looks safe to drop.

The table should stay, because the company offers Enterprise Frontier Safeguards (EFS) to those nonprofits, and this log of message IDs is how it ties data back to a customer. It serves two lookups. When the team reviews an EFS Safety Case and needs to know whose message is listed, it searches the log for that message ID. When an Access Transparency record in the company's Compliance API Activity Feed has no `user_profile_id`, the team takes `resource_details.id`, which is the message ID, and matches it in the same log. If a record has neither field, it names no customer.